**Q: I treat base64 and Files API uploads as two spellings of the same thing when giving Claude a PDF. Is there any difference in HIPAA status?**

There is. HIPAA eligibility for Claude's PDF support follows the delivery route. A PDF sent inline through the Messages API (`/v1/messages`) is eligible, and a PDF that goes through the Files API is not.

Base64 puts the encoded file inside the request itself:

```python
{"type": "document", "source": {"type": "base64", "media_type": "application/pdf", "data": pdf_data}}
```

The Files API form uploads the PDF first and then points to it by ID, which falls outside HIPAA eligibility:

```python
{"type": "document", "source": {"type": "file", "file_id": file_upload.id}}
```

The Files API still has its uses, such as PDFs you reuse often or keeping request payloads small, but the HIPAA-eligible status doesn't extend to it.